**Signing organization members out everywhere with the Anthropic C# SDK**

Signing the members of an organization out everywhere gained support in the Anthropic C# SDK on 2026-11-05. Error reporting grew on the same date: External Key validation failures received error codes, and ramp limit errors received an error code of their own. A C# project that wants the sign-out support or these codes finds them introduced in release 13.6.0.